**Q: We run self-hosted Claude Managed Agents against Amazon Bedrock and plan to add a Microsoft Foundry deployment, with our proxy in front of both. Any request-body difference to prepare for?**

Yes: `metadata.user_id`. The server never sends that field to Amazon Bedrock, to Claude Models on Google Cloud (Google managed), or to a model gateway that takes another request format. It does send it to Microsoft Foundry, to the Claude API, and to gateways that accept the same requests as the Claude API. The value is the label `cma-server` unless you set your own.

On the Foundry path, then, your proxy must accept `metadata.user_id` in the request body. If it rejects the field, every model call fails.